The 1-hour cache duration is an option of prompt caching on the Claude API. It once required a beta header, but that requirement ended on August 13, 2025. Since that date, a request can use the 1-hour duration for prompt caching without sending any beta header to enable it.